Lina is adding a settings panel to her company's internal admin portal. One toggle controls whether people at Anthropic can review a Workspace's activity, and she has wired it as a simple on/off switch that anyone on her team can flip.

The matching field in the Claude API is `inference_data_privacy.human_review` on Update Workspace (`POST /v1/organizations/workspaces/{workspace_id}`, beta organization API). It sets whether Anthropic's human review applies to the Workspace from now on. The value is an object whose `type` is `"enabled"` or `"disabled"`:

```json
{
  "inference_data_privacy": {
    "human_review": {"type": "disabled"}
  }
}
```

The two directions are not equal: `disabled` needs Anthropic's approval, so her panel should say so. The request requires the `anthropic-beta` value `efs-2026-10-01` and an OAuth token or an API key of a user or service account. Omitting `human_review` leaves it unchanged.